# Briefing: Three Setup Problems with the Zoom Video SDK UI Toolkit

The Zoom Video SDK UI Toolkit is a prebuilt web video interface distributed on npm. The `ui-toolkit/web` skill in the partner-built Zoom plugin for Claude (repository `anthropics/knowledge-work-plugins`) covers three problems that can appear during setup.

**The session does not join.** Check JWT authentication, which the skill calls the most common issue. A JWT (JSON Web Token) is required, and it must be generated on the server. The resulting token is what the toolkit receives in the `videoSDKJWT` config field.

**npm reports a React peer dependency error.** The install commands are these:

```bash
npm install @zoom/videosdk-zoom-ui-toolkit jsrsasign
npm install -D @types/jsrsasign
```

Which React versions work depends on the UI Toolkit release. The skill advises reading the peer dependencies of the installed package, and it notes that React 18 is commonly required.

**TypeScript rejects the stylesheet import.** In the skill's Next.js/React example, the CSS is loaded inside the component:

```typescript
await import('@zoom/videosdk-ui-toolkit/dist/videosdk-zoom-ui-toolkit.css');
```

When the compiler complains about that line, there are two options. One is to configure the app to accept CSS imports, for instance with this global declaration:

```typescript
declare module "*.css";
```

The other is to drop the inline import and load the stylesheet from a global entrypoint, which in Next.js means the layout or `_app`.